**A customer's access token: `bill_to: "self"` and other profiles**

A customer's access token in Claude Platform linked billing (beta) lets a Claude API request bill that customer, and two settings conflict with it. Setting `bill_to: "self"` returns a 400 `invalid_request_error`, so send requests that you pay for as your operator service account. Naming another user profile returns the same 400, so name only the profile of the customer whose token you're using. Neither response has an error code.